**One value the spawn script must parse for itself**

Most session details reach a Claude Managed Agents (beta) spawn script as ready-made environment variables, but the per-session credential doesn't. `ant beta:worker poll --on-work` passes the work item as JSON on standard input, with the credential in its `secret` field. The example script parses that JSON with `jq`, which makes `jq` a dependency on the machine running the poller.

```bash
# The claimed work item arrives as JSON on stdin.
ANTHROPIC_WORK_SECRET="$(jq -r '.secret // empty')"
export ANTHROPIC_WORK_SECRET
```

Once exported, the value goes to that session's sandbox alone, under the name `ANTHROPIC_WORK_SECRET`.